# Worked example: an iOS developer's day in Code after Claude Desktop v6.6395.0

Mara builds an iOS app with Code in Claude Desktop. She updated to v6.6395.0, released on 2026-11-17, and isn't on a third-party deployment.

**Testing a folding layout.** She opens the iOS Simulator pane and runs her app on an iPhone Duo simulator, folding it closed, half open and open. This release added that support. It requires Xcode 27.1 or later, and it was not yet available in third-party deployments.

**A base branch that stayed put.** Mara works in worktree sessions. She notices that her local base branch hasn't picked up her teammates' commits. The release stopped worktree sessions from updating the local base branch, and the checkout's files with it, in the background. She updates the branch herself:

```bash
git pull
```

**A renamed symlink.** During one session, a symlink appears in her repository's `.git` folder. After the sandboxed shell command finishes, she finds it under a new name with this pattern:

```
.<name>.claude-sandbox-quarantine-<id>
```

After each sandboxed shell command, a symlink that appeared in `.git` during the session is renamed this way. Had the disk been full or the name too long, it would have been deleted. Mara wants the link, so she waits until no session uses the repository and renames it back.

**An ignored allow rule.** One of her wildcard shell allow rules starts with `$HOME`. In Auto mode, the permission mode that relies on a safety check, the release made some wildcard rules stop counting, such as this one or a rule that names no program. That holds in managed settings too. The safety check decides those commands.